**Limiting models and effort levels for one group on Claude Enterprise**

To give a group a chosen set of Claude models, cap how high its members can set effort on each, and pick their starting model and effort, edit the custom role assigned to that group. Members need their role set to "Custom" for this to take effect. A model switched off for the whole organization stays out of reach, whatever the role says. All of these role-level controls live on the role editor's Models tab.